**Finding out why an MCP connection failed in Claude for Desktop**

When you need a record of what happened between Claude for Desktop and an MCP (Model Context Protocol) server, look at the log files that the app keeps on disk. Linux users will find them under `~/.config/Claude/logs/`, while Mac users should open `~/Library/Logs/Claude`. Note that the two paths differ in both location and capitalization: macOS uses `Logs` inside `Library`, and Linux uses lowercase `logs` inside the `Claude` folder under `.config`.